A sales manager at a contract manufacturer worries that an AI-drafted quote with a wrong number could go straight to a customer. She asks who signs off and how anyone would check the figures. In Claude for Manufacturing, Anthropic's plugin for manufacturers, the skills (processes Claude can run) are built to end with a user's review. The person responsible can review and approve the work before it reaches a customer or supplier. An estimator checks and releases a quote, and a quality engineer verifies a fix for the corrective action report. To support that review, Claude can link figures and claims back to the underlying data and documents. An estimator on her team can follow such a link from a number in the draft to the data behind it before releasing the quote.